An electronics hobby site offers a chat helper for circuit-board layout. Within one conversation, its low-cost model checks with a smarter model again and again. The developer assumed that the repeated part of the smarter model's prompt was being reused between checks, but never configured anything for it.

It isn't reused unless requested. The helper runs on the Claude API advisor tool (beta), and when the tool definition omits the `caching` field, the advisor model's prompt is not cached. Adding the field turns caching on for the advisor's own prompt. Its value has the same shape as a cache breakpoint:

```json
{
  "type": "advisor_20260301",
  "name": "advisor",
  "model": "claude-opus-5-5",
  "caching": {"type": "ephemeral", "ttl": "5m"}
}
```

Each advisor call then writes a cache entry at that TTL (time to live), and later calls in the conversation read the stable prefix. The `ttl` can also be `"1h"`.